`egress.allowed_hostnames` (`CMA_EGRESS__ALLOWED_HOSTNAMES`) lists the public hostnames that sandboxes of a self-hosted Claude Managed Agents server can reach through the egress gateway. Names are exact, and the setting is valid only with `egress.gateway_enabled: true`. A bare entry like `api.example.com` opens port 443 for `https` URLs and port 80 for `http` URLs. Adding a port, as in `api.example.com:8443`, limits the entry to that single port.